A recruiter using a job-posting assistant asks why the drafts keep missing the salary range. The developer wonders whether the lead agent ever passed that detail to the writer agent, and considers making the lead repeat its instructions in chat.

That workaround is unnecessary in Claude Managed Agents (beta). In a multiagent session, a coordinator delegates to agents that run in separate threads, and outgoing messages appear as `agent.thread_message_sent` events. The event means that the thread whose stream you are reading sent something to another thread. Its payload gives the destination in `to_session_thread_id` and `to_agent_name`, and the message itself in `content`. The session-level stream is the primary thread, which holds the coordinator's trace, so there the event records a task or follow-up sent by the coordinator to an agent. Logging `content` for events addressed to the writer shows exactly what it was told.